Every week someone on Rafael's support engineering team asks what to type after the name of the Claude Code slash command he wrote for pull requests. He would like the command itself to say what input it expects.

The `argument-hint` field does this. Placed in the YAML frontmatter at the top of the command file, it documents the expected arguments for users and for autocomplete. The plugin-dev plugin's frontmatter reference defines it as an optional string with no default, so a command has no hint until its author writes one. The general format is:

```yaml
argument-hint: [arg1] [arg2] [optional-arg]
```

Rafael's command takes only the number of a pull request, so his line is short:

```yaml
argument-hint: [pr-number]
```